A faulty certificate, an unreachable server, and a slow server each produce their own error when the Claude API delivers OpenTelemetry spans to your OTLP endpoint. TLS trouble, with the certificate as one example, is reported as "TLS failure". If the API can't establish a connection, you see "Connection failure". A response that comes too late shows as "Timeout". Hover over **Failing** in the Console's **Delivery** column to read which one occurred.